**Q: When my `canUseTool` callback approves a call in the TypeScript Agent SDK, what else can I send back with the approval?**

The allow form of `PermissionResult`, the object your callback returns, needs only `behavior: "allow"`. Four more fields are optional:

```typescript
{
  behavior: "allow";
  updatedInput?: Record<string, unknown>;
  updatedPermissions?: PermissionUpdate[];
  toolUseID?: string;
  decisionClassification?: PermissionDecisionClassification;
}
```

`updatedInput` is a plain object, and a simple approval can pass the callback's own `input` argument there. `updatedPermissions` carries permission updates and may hold at most 4,096 items, counting each update plus every entry in its `rules` or `directories` list. Go over that and Claude Code denies the call. `toolUseID` is a string, and `decisionClassification` chooses the `source` value that the `tool_decision` event reports.